A developer building a Claude agent on AWS may need it to resume earlier work in a new session. Whether the application calls Claude Platform on AWS, Amazon Bedrock (bedrock-runtime) or Amazon Bedrock, the Messages API offers a way to do this with all models. All three AWS routes support the memory tool, which has Claude record what it learns under `/memories` and read it back later.